**Budget planning is my job this year, and I have to project Claude API costs. Which partner handles forecasting, and which ones count as FinOps tools?**

CloudZero is the partner described for forecasting. It is a cloud intelligence platform for tracking and forecasting costs.

Two other partners are FinOps platforms. Harness covers cloud and AI cost management, and Vantage covers LLM cost and usage observability. Harness is worth a look if you want Claude spend managed alongside cloud costs, and Vantage if your interest is visibility into LLM cost and usage.

All three are among the seven partner platforms that offer ready-to-use integrations for monitoring Claude API usage and cost, so you can adopt one without writing custom code.